Mei left Claude working on an Android emulator test on her office computer. Checking in from another device, she sees no progress and wants to know whether the machine is still reachable.

Projects in Claude Code (public beta on Pro, Max, Ultra, Team, and Enterprise plans) show this on the thread, the session for one task, when it runs on your computer through Remote Control. While the thread runs, a laptop icon in its header indicates whether the computer is connected. Clicking the icon shows which folder the thread is using and offers a way to turn the connection off.

Two causes could explain the silence. The thread pauses while that computer is asleep. It stops if the Claude desktop app or the `claude remote-control` command quits. Mei opens the thread and checks the icon first.